**What counts as "limited instructions" when classifying a Claude offering?**

*Users type into a box, but we wrap everything in our own system prompt. I figured that means we control the instructions.*

It doesn't. When you classify an offering as promptable or non-promptable on Claude Platform, instructions count as open-ended if end customers (your own customers) can type their own requests. Adding a system prompt doesn't change that.

Instructions count as limited when end customers click a button, pick an option, or supply content, and you alone write the instructions. A meeting recap is an example: you author the instructions and people get a summary.

Your text box means open-ended instructions. The offering is promptable if output is open-ended too, and it can be non-promptable only if your product enforces a limit on output.